**Q: I'm new to MCP and short on time. Which part of the architecture should I study first if I plan to use an SDK?**

Start with the data layer protocol. This is the part of the Model Context Protocol (MCP) that describes how MCP servers can provide context to an AI application, and most developers will likely find it the most useful piece to learn.

The reason is that the MCP SDKs, which implement MCP in different programming languages, abstract away many concerns. The data layer is where you meet the core primitives: tools, resources, prompts and notifications. When you need specific implementation details, turn to the documentation for the SDK in your language.